`new Anthropic()`, called with no arguments in the Anthropic TypeScript SDK, builds a client that takes its credentials from the environment: the `ANTHROPIC_API_KEY` variable, the `ANTHROPIC_AUTH_TOKEN` variable, or a profile created by `ant auth login`. For local development, including work on Claude Managed Agents, this form is preferred to hardcoding a key. The `apiKey` option is reserved for cases where one specific key has to be injected.

```typescript
import Anthropic from "@anthropic-ai/sdk";

const client = new Anthropic();
```